SEP-2640, the Model Context Protocol (MCP) Skills Extension (created 2026-04-23, status Final), treats skill name collisions as an impersonation surface. Names are not unique across origins, so host applications MUST resolve them within a per-origin namespace, identifying each server by a host-assigned label instead of its self-reported `serverInfo.name`. An MCP-served skill MUST NOT silently shadow, replace or intercept invocations of a same-named skill from any other origin, the host's filesystem skills included, and hosts SHOULD surface collisions to the user. A name binds to whatever bytes its origin currently serves and implies no authorship or endorsement.